# Worked example: a Claude Code session that thrashes, then freezes

Priya is refactoring a service with Claude Code when this error appears: `Autocompact is thrashing: the context refilled to the limit...`. It tells her that automatic compaction did its job but the context hit the limit again straight afterward, several times in succession.

**Checking the window.** At the Claude Code prompt she runs `/autocompact`, and it shows `auto (400k tokens)`. That is the reading for which a larger window is the suggested fix, so she raises the auto-compact window to 1M and resends her prompt:

```text
/autocompact 1M
```

**Finding the cause after a clear.** On another project she has already run `/clear`, because she no longer needed the earlier conversation, and the error still comes back. She runs `/context` and compares `Messages` with the rows above it. Those other rows together are larger, which means the material loaded at session start leaves too little room, so she trims what loads at startup. Had `Messages` been the largest row, a file or tool output in the new conversation would have been responsible. She would then have asked for reads in smaller chunks, run a focused `/compact`, or moved the work to a subagent with a separate context window.

**Recovering from a hang.** Later that day Claude Code stops responding. Priya presses Ctrl+C, which attempts to cancel the current operation. Nothing changes, so she closes the terminal, opens a new one, changes to the same project directory and picks the session back up:

```bash
claude --resume
```